**My embedded Zoom meeting threw a numeric error and I have no idea what it means. What range do these web SDK codes cover, and where does the Zoom plugin keep the list?**

The troubleshooting index of the Zoom Meeting SDK Web skill, in the partner-built Zoom plugin of Anthropic's knowledge-work-plugins repository, describes the Zoom Meeting SDK Web error codes as falling in the 3000-10000 range. They are listed in the skill's `troubleshooting/error-codes.md` file, which the index labels "All SDK error codes (3000-10000 range)". Look your number up there. The same index names a second file, `troubleshooting/common-issues.md`, which offers quick diagnostics and fixes.